Camille wants small logos beside each connected server in the Model Context Protocol (MCP) client she is building for a design studio. Her image loader handles only PNG, and she wonders whether that is enough.

It is not. In MCP 2026-07-28, the `Implementation` interface, which describes an MCP implementation, has an optional `icons` field: an array of sized `Icon` objects that the client can display in a user interface. A client that supports rendering icons MUST handle at least `image/png` and `image/jpeg` (and `image/jpg`), both regarded as safe and universally compatible. It SHOULD also handle `image/svg+xml`, which is scalable but requires security precautions, and `image/webp`, a modern, efficient format. Camille must add JPEG to comply, and WebP and SVG are the recommended next steps. Because `icons` is optional, her layout also has to cope with implementations that provide none.